Transcripts that a Claude app has already produced can reveal whether an instruction has any effect, before anyone touches the prompt. If a line demands narration phrases, count those phrases; if it demands a plan file, count the plan-file writes. The same goes for forced reasoning blocks, capped or repeated reads and suite runs after each edit. Because the prompt may contain the very marker being searched for, its own occurrences must come off the total or they will pass for real activity. This corrected tally is an engagement census.